If a credential that was supposed to appear as a placeholder is unreadable inside Claude Code's sandbox on Linux or WSL2, the path may be the cause. A glob, a file larger than 8 MiB, and a file that isn't UTF-8 are among the cases where masking gives way to a read block, so each file should get an entry of its own. Mask-only fields written on an entry whose mode is `deny` are accepted and simply have no effect. Both rules belong to the `mask` and `deny` modes of `sandbox.credentials.files`.